**Advisor result has neither `text` nor `encrypted_content`**

*Occasionally an advisor block reaches my code with both fields missing. Is the response malformed?*

That is a failed consultation. The Claude API advisor tool (beta) reports the failure inside the usual `advisor_tool_result` block, whose `content` becomes an `advisor_tool_result_error` with an `error_code` field. For example, going past the tool's `max_uses` cap on consultations per request produces this `content`:

```json
{"type": "advisor_tool_result_error", "error_code": "max_uses_exceeded"}
```

Seven codes are possible: `max_uses_exceeded`, `prompt_too_long`, `too_many_requests`, `overloaded`, `unavailable`, `execution_time_exceeded` and `model_not_found`. Add a branch for this `content` type alongside the ones for `advisor_result` and `advisor_redacted_result`, and read `error_code` there.